Per-turn prompt caching in a message thread (beta, Claude Messages API) is a choice made before the first turn, since a thread does no caching unless asked and the setting cannot vary afterwards. A developer who wants it adds one optional argument while building the SDK thread helper, and that value must stay identical on every request of the thread. The argument is `cache_control={"type": "ephemeral"}` in Python (`anthropic` 2.2.0 or later) and `cache_control: { type: "ephemeral" }` in TypeScript.

```python
thread = client.beta.messages.thread(
    model="claude-opus-5-6",
    max_tokens=16000,
    cache_control={"type": "ephemeral"},  # optional
)
```